# Budget memo: what an invalidated prompt cache costs on each Claude model

**Purpose.** This memo helps anyone forecasting Claude API spend for long conversations put a price on cache invalidation.

**Mechanism.** A cached prefix is normally billed as a cache read. Once a change invalidates it, the affected part is billed as a cache write instead. For the 5-minute cache, a write costs 1.25x the input price. The read price is not one number; it varies by model, and so does the penalty.

| Model | Read price (x input) | 5-minute write as a multiple of a read, at list prices |
| --- | --- | --- |
| Claude Fable 5.2, Claude Mythos 5.2, Claude Fable 5.1, Claude Mythos 5.1 | 0.025x | 50 |
| Claude Opus 5.5, Claude Sonnet 5.5 | 0.05x | 25 |
| Claude Haiku 5.5 | 0.1x | 12.5 |

The last column is 1.25 divided by the read multiplier.

**Events to count.** The forecast should include each mid-conversation change to the system prompt, a tool definition, `effort`, the thinking configuration or the `speed` setting. A switch of structured outputs format counts too, since it invalidates that conversation's cache.

**Measured amounts.** Anthropic ran a test on the Messages API with Claude Fable 5.1, Claude Opus 5.5 and Claude Sonnet 5.5. The cached conversation was about 100,000 tokens long and contained the model's first reply along with its thinking.

- A system prompt edit cost as much as $1.26 USD, about 25 to 50 times the price of the same text sent as a mid-conversation system message.
- A top-level effort change cost as much as $1.02 USD, 20 to 40 times the price of changing effort in a message.
- Either change made in a message cost no more than $0.026 USD.

**Caveat.** The low figure applies only where the model supports the in-message form, and per-message effort is in beta.